**I'm new to the web-artifacts-builder skill in anthropics/skills. Could you walk me through how Claude gets from nothing to a finished artifact?**

The skill gives Claude five steps for building a frontend claude.ai artifact:

1. Initialize the frontend repo using `scripts/init-artifact.sh`.
2. Develop the artifact by editing the code that the script generated.
3. Bundle all the code into a single HTML file using `scripts/bundle-artifact.sh`.
4. Display the artifact to the user.
5. Test the artifact, which is optional.

Two of the steps are handled by scripts, one at the start and one after development. Testing comes last, after the user has already been shown the result, and it is the only step marked optional.